**I'm mapping out which Pipedrive record types Claude can fetch through the official connector. Which "get" tools are there?**

The Pipedrive connector's listing in the Claude marketplace shows thirteen retrieval tools. Twelve come in singular and plural pairs: `getActivity` and `getActivities`, `getDeal` and `getDeals`, `getNote` and `getNotes`, `getOrganization` and `getOrganizations`, `getPerson` and `getPersons`, and `getStage` and `getStages`. The thirteenth, `getLeadConversionStatus`, has no plural partner. Going by those names, the record types covered are activities, deals, notes, organisations, persons and stages, plus the status of a lead conversion.